**Workspace trust prompt in `claude agents`**

`claude agents` received a workspace trust prompt in Claude Code 2.1.225, released August 8, 2026. The prompt appears when the command is used in a directory that is untrusted. This brought `claude agents` in line with the plain `claude` command, which already showed a trust prompt for untrusted directories.

```
claude agents
```